**Q: Writing a runbook entry for "Bundle target not found" in the Claude Tag API. What should on-call check?**

A Bundle target is what you get back when you attach a Claude Tag Bundle, and it names a Slack channel or workspace. Its ID starts with `btgt_` and fills `{target_id}` in paths. For a valid ID that returns `404`, list three checks:

1. Does the target belong to another Bundle than the one in the request?
2. Was the target detached?
3. Is the channel or workspace that it names no longer set up in Claude Tag?

Any one of these produces the `404`. An ID that isn't a valid Bundle target identifier returns `400` instead. The Claude Tag API is in beta and available only to Claude Enterprise organizations.